Server-sent events (SSE) are the transport that the Claude Messages API uses to send a response in increments. An event consists of a name line, for example `event: message_stop`, and JSON data, and the `type` value in that data repeats the name. A client receives this format by including one field in the request that creates the Message:

```json
"stream": true
```